`ranked` is an optional array on the Claude Compliance API activity `org_claude_code_managed_settings_assignments_updated`, which records the replacement of an organization's Claude Code list of group-to-profile assignments. The array holds the new list in rank order. Each object in it has two string fields: `group_id`, the tagged ID (`rbac_group_...`) of the user group, and `profile_id`, the tagged ID (`cmsp_...`) of the settings profile.